**Inspecting a flagged cell before accepting a fix**

Before agreeing to a change that Claude proposes in a workbook, a user should examine the flagged formula and compare it with the surrounding pattern. In Claude Academy's reserve review example, Triangles!K47 held a hard-coded value while every other cell in column K pulled from a table. Reaching such a cell takes a click: selecting the sheet reference in the Claude for Excel sidebar sends Excel straight to it.